"Preparing your security program for AI-accelerated offense" is the separate Anthropic document that covers external risk from AI. Deputy CISO Jason Clinton points readers to it from his CISO guide to agentic AI, which itself focuses on internal risks. The external risk, as Clinton summarizes it, is that AI is collapsing the time between a vulnerability existing and a working exploit. When he wrote, Anthropic expected that in the coming months AI models would find vast numbers of bugs that had sat unnoticed in code, sometimes for years, and chain them into working exploits.